Wanting fewer clicks, the developer of a photo library connector plans to grant access automatically whenever the incoming URL says that the person chose Claude.

That shortcut is unsafe in signing in with Claude (beta). Anyone can add `idp_hint=claude` to a URL, so the parameter proves nothing about the person or about the OAuth client that sent the request. The connector's authorization server always shows its permission screen, the page where a person allows an OAuth client to access their account. There they can see which client is asking, in case it isn't Claude.

The screen displays three details:

* The client's name
* The host of the client's `redirect_uri`
* The email address of the person's account with the product, here the photo library